**Two GoHighLevel campaigns, different subject lines. Can the email plugin tell me if the gap is real?**

Use compare-email-campaigns, one of the skills in the Email Marketing for GoHighLevel plugin that MakeBox lists in the Claude marketplace. It compares two or more email campaigns on four measures: opens, clicks, unsubscribes and bounces. Its description says it will "say honestly whether the difference means something." The skill is intended for cases like yours, when someone asks which newsletter or subject line worked.